Running a data-import server for a museum catalogue, Ingrid needs a paused job to describe a form for the curator to fill in. The persistent workflow example in Model Context Protocol (MCP) proposal SEP-2322 (created 2026-02-03) shows the `tasks/result` response for a task awaiting input:

```json
{
  "id": 3,
  "jsonrpc": "2.0",
  "result": {
    "resultType": "input_required",
    "inputRequests": {
      "echo_input": {
        "method": "elicitation/create",
        "params": {
          "mode": "form",
          "message": "Please provide the input string to echo back",
          "requestedSchema": {
            "type": "object",
            "properties": { "input": { "type": "string" } },
            "required": ["input"]
          }
        }
      }
    }
  },
  "_meta": {
    "io.modelcontextprotocol/related-task": {
      "taskId": "echo_dc792e24-01b5-4c0a-abcb-0559848ca3c5"
    }
  }
}
```

`inputRequests` is a map keyed by name. Here the entry is an elicitation, which the client presents to the user. The `_meta` entry ties the response to its task. SEP-2322 is a Final, historical record, so Ingrid checks the current MCP specification as well.